Priya, a developer at a logistics firm, has been asked to build a bot that posts delivery updates into her company's Zoom Team Chat. Her manager wants each update to have a title, a few labeled details and a button. Priya wonders what format the bot has to send.

The team-chat skill in the partner-built Zoom plugin for Claude, kept in the anthropics/knowledge-work-plugins repository on GitHub, answers this. It says that messages sent through the Zoom Chatbot API use a card-like JSON structure, often called "message cards". Priya's bot therefore builds a JSON payload, with the title in `content.head` and an array of blocks in `content.body`. For the individual components, the skill points to its component reference, `references/message-cards.md`. "Message cards" is the term she will meet there.